Anthropic's article "Building effective human-agent teams" (June 24, 2026) sets out what happens after a team's north star, its ambitious long-term goal, has been clearly put in writing. Humans share the goal with the agents on their team, and then they explicitly name which agents can proactively suggest new workstreams. The article's reason for this selection is that it is unlikely every agent on the team will have the prerequisite skills and trust to suggest work successfully.